Work on organizing Model Context Protocol tools, resources, prompts and tasks beyond flat lists is incubated in a dedicated GitHub repository. A developer looking for the incubation space of the MCP Progressive Disclosure Working Group will find it under the `modelcontextprotocol` organization, in the repository named `progressive-disclosure-wg`, giving the full path `modelcontextprotocol/progressive-disclosure-wg`.